Homograph attacks are a known weakness of the domain filters on the Claude API's web search and web fetch tools. They rely on Unicode characters that resemble ordinary letters. For instance, `аmazon.com` spelled with a Cyrillic `а` looks exactly like `amazon.com`, yet it is another domain, so it can bypass a filter. Keep every entry in `allowed_domains` and `blocked_domains` to ASCII characters, and go through the entries you already have to find any non-ASCII ones.